**I got an Entra ID token with my own developer login and our gateway accepted it. Does that count as testing the `azure` supplier for self-hosted Claude Managed Agents?**

No, because it exercises the wrong identity. The `azure` credential supplier gets Microsoft Entra ID tokens issued to the server's own Azure identity, not to you. Your login being accepted tells you little about how the model gateway treats the server's token, particularly if the gateway's app registration requires an app role that must be assigned to the server's identity.

Before you rely on this supplier, run a turn through the gateway under the same identity that your servers will use. The `upstream credential resolved` log line isn't a substitute, since it says only that the server found a credential.